The shared build machine that Noor administers is about to host a database driver migration with many parallel agents. The project's test suite is long and heavy, and she asks whether blocking test commands in the agents' settings is enough to keep the machine healthy.

The Claude Code Migration Kit warns that it may not be. Long test commands run by parallel agents exhaust sockets, disk and process limits. The kit's test deny rules, installed in `.claude/settings.json`, leave re-running tests to the build daemon during Step 6, while fixer agents work read-only from failure evidence. For heavy suites, the kit adds that OS-level resource isolation, such as cgroups, may be needed on top of these denies.

Noor keeps the test deny rules and, because this suite is heavy, considers adding cgroups as a second layer, as the kit suggests.